**Chat search in the Claude apps**

A new chat with Claude can reach back into earlier ones. Chat search is the feature that does this: the user asks Claude to look through previous conversations, and Claude brings the relevant details into the current chat. It is offered on the paid plans (Pro, Max, Ultra, Team, and Enterprise) on the web, in Claude Desktop, and in the Claude Mobile apps. On an Enterprise plan whose organization uses customer-managed encryption keys, past chats can't be searched, because conversation content is encrypted.

Once chat search has been rolled out to an account, it is on by default, and an ordinary request is enough to use it. Typical phrasings are "What did we discuss about [topic]?", "Can you find our conversation about [subject]?", and "Let's continue where we left off with [project]." The searches use Retrieval-Augmented Generation (RAG), and each one shows up in the current chat as a tool call.

Searches have boundaries. Claude can search all chats that sit outside of projects, and it can search individual project conversations, where a search stays within that specific project. Chats in which Claude has used the person's linked accounts in Personal Finance are a separate case: Claude is designed not to search them.

The feature can be switched off. In Settings > Your Claude (Settings > Memory in the older Settings layout), the toggle labeled Search and reference chats controls it. The same toggle decides whether Claude Duet, a research preview for Pro, Max, and Ultra plans, can search past chats, so turning it off applies to Duet as well.